`"drop_block"` is the value to give `thinking.block_binding.prefix_mismatch_behavior` in the Claude API so that a conversation can go on after the 400 error "The block is bound to a different conversation." The setting is in beta and needs the `thinking-binding-controls-2026-08-01` beta header. Send both the header and the setting on the retry and on each later request in that conversation. Claude Sonnet 5.5 and Claude Haiku 5.5 accept `block_binding` only together with adaptive thinking:

```json
{
  "thinking": {
    "type": "adaptive",
    "block_binding": {
      "prefix_mismatch_behavior": "drop_block"
    }
  }
}
```